# Design Note: Storing Before-and-After Values from Compliance API Settings Updates

**Context.** An internal tool saves entries from the `updates` array of `ClaudeOrganizationSettingsUpdated` activities, fetched from the Compliance API at `GET /v1/compliance/activities`. A first draft used two boolean columns for `previous_value` and `current_value`.

**Problem.** Boolean columns fit types such as `member_usage_dashboard_visible`, which records whether the member usage dashboard visibility setting is on. Other types use different shapes:

- `account_session_duration_seconds` holds numbers, giving the enterprise account session duration in seconds.
- `disabled_admin_request_types` holds arrays of strings naming the admin request types that are disabled for the organization.
- `default_workspace_settings` holds an object for the default workspace setting, with an optional boolean `enable_api_keys` whose default is `true`.
- `vcs_connections` holds arrays of objects describing the organization's version control system (VCS) connections.

A VCS connection object has a `type`, for which `"github"` is the only listed provider, and an `org_name` string. It may also have an `org_id` string and `metadata`, a map of strings; either can be null.

```json
{
  "type": "vcs_connections",
  "previous_value": [],
  "current_value": [
    { "type": "github", "org_name": "example-org", "org_id": null }
  ]
}
```

**Decision.** The tool stores both values as nullable JSON, next to a text column for the update's `type`, and selects a renderer by that type. The renderer keeps the outer `type` (`vcs_connections`) apart from the inner one (`github`). It also avoids treating an omitted `enable_api_keys` as false, since the field's default is `true`.